# Checklist: secrets to have ready before self-hosted Claude Managed Agents runs on PostgreSQL

Setting `store.backend: postgres` on a self-hosted Claude Managed Agents server makes three values necessary that have no default. Credentials never belong in the YAML settings file, so plan to pass them through the environment.

- [ ] **Connection string.** `CMA_STORE__DATABASE_URL` (`store.database_url`) tells the server how to reach PostgreSQL and is required. You can skip `CMA_STORE__CONTROL_DATABASE_URL` (`store.control_database_url`) unless upkeep connections, such as the heartbeat, need a different string, since it falls back to the main one.
- [ ] **Server API key.** `CMA_SERVER__API_KEY` (`server.api_key`) is required, with one exception: `auth.refuse_server_api_key` set to `true`. A key that the server generates, saves to a file, and reports by logging the path is a feature of the `memory` backend.
- [ ] **Encryption key.** `CMA_STORE__CREDENTIALS_ENCRYPTION_KEY` (`store.credentials_encryption_key`) holds 32 random bytes in base64 and encrypts the credentials kept in the database. If you use the Docker Compose or Kubernetes install, it is set for you. The server refuses to start when this key appears in the settings file. It also refuses when the key is missing, unless the next item applies.
- [ ] **Decision on running without a key.** `store.allow_unencrypted_credentials` (`CMA_STORE__ALLOW_UNENCRYPTED_CREDENTIALS`) is `false` by default. Turning it to `true` allows a keyless start, at the cost of credentials stored in plain text. You need the key regardless on Docker Compose, when `git.allowed_hostnames` is set, when OAuth credentials are stored with no secret manager, or when the database has ever had a key.

The startup log lists the settings you set along with where each value came from, and it prints `***` in place of a secret.